`processing_status` is the field that tells whether a Message Batch, a collection of Messages API requests submitted to the Claude API together, has been processed. The value to look for is the string `'ended'`. From that point on, code written with the Anthropic TypeScript SDK can pass the ID of the batch, which `client.messages.batches.create()` returned earlier, to the results method:

```typescript
// Once the batch has processing_status === 'ended'
const results = await client.messages.batches.results(batch.id);
```